Paying a first employee in a new country requires a local payroll provider or an EOR (employer of record) confirmed to run payroll and local social contributions, a budget for mandatory employer contributions, and local banking when the company uses an entity. Legal checks that the comp model includes pension, social insurance and healthcare contributions, asks how equity grants will be administered, and asks whether employer-side withholding at vesting has been modeled. Anthropic's international-expansion skill, in the employment-legal plugin, assigns this work to Finance/Payroll and requires it before the first paycheck.